A cost forecast built on Claude Haiku 4.5 measurements needs rework before it can describe Claude Haiku 5.5: prompts must be counted again and `max_tokens` reviewed. For the same text, expect approximately 30 percent more tokens, varying with content. In multi-turn conversations the gap is larger than that figure alone explains. The first effect comes from the newer tokenizer shared with Claude 4.7 and later models, and the second from thinking blocks of every earlier assistant turn staying in context as input tokens.